**What statuses can a spend limit increase request have in the Claude API?**

There are three. The `BetaSpendLimitIncreaseRequestStatus` type, in the Claude API's beta organization Spend Limit Increase Requests resource, takes one of these string values:

```
BetaSpendLimitIncreaseRequestStatus = "approved" or "denied" or "pending"
```

The `"pending"` value matters for anyone acting on requests, since the approve endpoint and the deny endpoint both operate on a pending spend limit increase request. Automatic approval is not a separate status value. Whether a request was approved automatically under the organization's auto-approval setting is described by `BetaSpendLimitIncreaseRequestResolution`, as `auto_approval`.